`"speed": "fast"` is the line to delete when a Claude Opus 5.5 request moves to Claude Opus 5.6 at standard speed. The model ID changes too, while `max_tokens` and `messages` stay as they were. Users of Claude Opus 5.5 or Claude Opus 5 whose platform lacks fast mode for Claude Opus 5.6 can make this move or use Claude Opus 5.5.

Before:

```json
{
  "model": "claude-opus-5-5",
  "max_tokens": 4096,
  "speed": "fast",
  "messages": [{ "role": "user", "content": "..." }]
}
```

After:

```json
{
  "model": "claude-opus-5-6",
  "max_tokens": 4096,
  "messages": [{ "role": "user", "content": "..." }]
}
```